Monday morning at a veterinary-clinic software company, the scheduled record check is red: not one of the weekend's new entries passed. The check is `axt-verify`, Anthropic's open-source verifier for the Access Transparency transparency log (beta), and it exited `1` because the inclusion proofs did not reproduce the signed root hash.

An outdated release can cause this pattern. A leaf version identifies which fields a log entry commits to, and a release that cannot rebuild a version fails every event that has it. If the installed release is not the newest, copy the state file, keep that copy and the output, then upgrade (Go 1.27 or newer) and run on the original `--state` file:

```bash
go install github.com/anthropics/axt-verify/cmd/axt-verify@latest
```

Failures that survive the upgrade, or that occur on the newest release, are a security finding to report to your Anthropic account representative or Anthropic support.